The Anthropic-hosted option, Microsoft Foundry (hosted on Anthropic), has one API listed for mid-conversation system messages: the Messages API. Managed Agents is not listed. A developer appends a message with `role` `"system"` to `messages` to add an instruction partway through the conversation. The models that accept it are Claude Fable 5.2, 5.1 and 5, Claude Mythos 5.2, 5.1 and 5, Claude Opus 5.6, 5.5, 5 and 4.8, Claude Sonnet 5.6 and 5.5, and Claude Haiku 5.5.